Anthropic's data retention exemption, which allows supported Covered Models (models that require data retention) under Legacy zero data retention, excludes products for people outside your company. Such products count as **Customer use** whether or not they are a promptable offering, meaning one where outside users prompt the model and get open-ended responses. Once the product's organization gets **Customer use** during the Finish setup step of Enterprise Frontier Safeguards (beta), you can't undo the setting yourself. Choose how that product will get access before you reach that step.